Which imports belong at the top of a Java file that calls Claude? With the Anthropic Java SDK they come from two packages. Three classes are found in `com.anthropic.models.messages`: the response (`Message`), the request parameters (`MessageCreateParams`) and the model constants (`Model`). The fourth import supplies the client, and no key is passed to it in code. The SDK reads `ANTHROPIC_API_KEY` automatically, and when that variable is unset it uses the credentials from an `ant auth login` sign-in. That client class is `AnthropicOkHttpClient`, in `com.anthropic.client.okhttp`, and one line creates it:

```java
var client = AnthropicOkHttpClient.fromEnv();
```